A CTO named Dmitri is planning next quarter's budget. His team's Claude integration is used today by pilot customers who typed in its address, and he worries that a public listing would move it onto an entirely different system.

It would not: directory connectors and custom connectors in Claude run on the same infrastructure. A connector is how an MCP server, the service giving Claude access to a product or data, appears to Claude users. The two kinds differ in how people obtain them. A custom connector is added by a user or an organization Owner who enters its URL, with no review by Anthropic. A directory connector is published after Anthropic approves it, so that people find it in Claude. Dmitri's team can also consider offering both, and should plan for the review that a directory listing requires.